**Claude Code features that accumulate instead of competing**

For two feature types, Claude Code picks no winner among your personal setup, the project's, and your organization's: everything defined takes effect together. Those types are hooks and CLAUDE.md files. Each comes with a caveat. Settings exist that turn off some hooks. And because every level's instructions apply, contradictory CLAUDE.md instructions leave Claude free to go with either, which is the reason to avoid letting them disagree.